**We keep one config table of Claude models per cloud. For threshold compaction, do Google-managed Google Cloud and Anthropic-hosted Foundry need separate rows?**

One row can serve both. Claude Models on Google Cloud (Google managed) and Microsoft Foundry (hosted on Anthropic) offer threshold compaction, the automatic summarizing of older context at a token threshold, in beta through the Messages API for an identical set of 17 models. The set covers five families: three Claude Fable models, three Claude Mythos models, six Claude Opus models, four Claude Sonnet models and Claude Haiku 5.5. Give Microsoft Foundry (hosted on Azure) its own row, since it lists only seven models.